**Colon or space before `retrieve`?**

*Every `ant` org command I've used chains colons, like `ant beta:organization:users list`. For details about the organization itself, I keep wanting to tack on another colon segment. What's the right form?*

Use a space and no sub-resource:

```bash
ant beta:organization retrieve
```

In these commands a colon introduces a sub-resource such as `users` or `workspaces`, and the verb follows a space. Organization info belongs to the organization itself, so `retrieve` comes directly after `beta:organization`. Anthropic's Python SDK has the same shape, with the method on the top-level accessor: `client.beta.organization.retrieve()`. Over raw HTTP, the Admin API endpoint is `GET /v1/organizations/me`. Go names it differently, as `Organization.Get(ctx)`.